# Design Note: A Python Chargeback Job on the Claude Usage & Cost Admin API

**Goal.** Finance wants Claude API spending allocated to the teams that incurred it, a practice called chargeback. The Usage & Cost Admin API fits because it exposes an organization's usage and cost data to code, and cost attribution by workspace and financial reporting are among its common uses. The same integration can later serve usage monitoring, cost optimization and cache efficiency analysis.

**Data needed.** On the cost side, the API provides detailed breakdowns by service type and spending trends across workspaces, which supply the finance and chargeback reports. The reports must state one gap: Priority Tier costs use a different billing model and never appear in the cost endpoint.

**Client.** The job adopts the Claude Cookbook's Python wrapper, `AnthropicAdminAPI`, whose constructor validates credentials up front:

```python
self.api_key = api_key or os.getenv("ANTHROPIC_ADMIN_API_KEY")
if not self.api_key:
    raise ValueError(
        "Admin API key required. Set ANTHROPIC_ADMIN_API_KEY environment variable."
    )
if not self.api_key.startswith("sk-ant-admin"):
    raise ValueError("Invalid Admin API key format.")
```

The job passes no key argument, so the wrapper falls back to the environment variable. A missing key, or one without the `sk-ant-admin` prefix, stops the run before any network call.

**Failure policy.** The wrapper sets a 30-second timeout on each request and distinguishes two HTTP statuses, which the job handles differently:

| Status | Wrapper's interpretation | Job's response |
|---|---|---|
| 401 | Invalid API key or insufficient permissions | Stop and alert the owner |
| 429 | Rate limit exceeded | Retry later |

Other HTTP error statuses surface as a `requests.exceptions.RequestException` whose message begins with "API error", and the job logs them.